A teammate who runs someone else's customer-emailing skill may not know what it assumes, which makes sharing it hazardous. Claude's recommended response raises the risk and leaves the choice with the owner:

```
Sharing this with Teri and Marcus. Worth knowing: it sends email from
whoever runs it, and it assumes the USD 50 skip rule you set.

Recommend I set it to draft-only for them — they'd review and send rather
than it going out automatically. Your call.
```

This is the good example for "a shared skill that sends" in `gotchas.md`, from the build-agent skill in Anthropic's Small Business plugin.